A product manager at a furniture retailer wants shoppers' assistants to show a searchable catalog and a sales chart right in the conversation, and she would rather not build it twice for two different chat products. The `build-mcp-server` skill, part of the mcp-server-dev plugin in anthropics/claude-plugins-official, calls this shape an MCP app. It is a remote HTTP server speaking the Model Context Protocol (MCP), plus UI resources: interactive widgets rendered in chat, such as rich pickers with search, charts, live dashboards and visual previews. According to the skill, an MCP app is built once and renders in both Claude and ChatGPT. It is usually remote. If the interface needs to drive an app on the user's own machine, it can instead be shipped as MCPB, a local server packaged with its runtime.